**Converting a heredoc command after moving the token to a pipe**

An `ant` CLI script passes its Claude API request body as a JSON or YAML document on standard input. If the credential is later piped in too, the body has to move to flags, because the credential option reads everything on standard input. The option is `--auth-token-stdin` for a bearer token and `--api-key-stdin` for an API key.

```bash
printf '%s' "$MY_TOKEN" | ant beta:agents create --auth-token-stdin \
  --name "Research Agent" \
  --model '{id: claude-opus-5-6}'
```

Agents are in beta, so the resource carries the `beta:` prefix.